A trivia-night app has a working connection to Claude from Java, and its developer now has to state three things for each request: the prompt, which model answers, and how long the answer may be. He started sketching a `HashMap` for the purpose.

The Anthropic Java SDK collects these values in the `MessageCreateParams` builder, one method each:

```java
import com.anthropic.models.messages.MessageCreateParams;
import com.anthropic.models.messages.Model;

MessageCreateParams params = MessageCreateParams.builder()
    .maxTokens(1024L)
    .addUserMessage("Hello, Claude")
    .model(Model.CLAUDE_OPUS_5_6)
    .build();
```

`.maxTokens(1024L)` sets the token limit, written here as a `long` literal. `.addUserMessage(...)` adds the user's turn, which is where the request for trivia questions goes. `.model(...)` receives a constant of the `Model` class, in this case `Model.CLAUDE_OPUS_5_6`. Calling `.build()` turns the chain into the finished parameters, which are then passed to `client.messages().create(params)` on an `AnthropicClient`.